When a run of `/math-proof:siege` fails to reach its goal, the final document rests on the results proved along the way. For that reason the math-proof plugin's skill forbids deleting them from the summary and has the judge label an unused one 'not on the current line'. The results kept, with locators, are PROVED lines giving general theorems over all parameters, exact reformulations or reductions of the goal to a named simpler or classical statement, and complete solutions of natural special cases. Starting at round ESC_ROUND, they are collected under the heading Standing results.